The dispatcher's Role in a Claude Managed Agents sandbox namespace gives no access to templates, RuntimeClasses, StorageClasses, the namespace object or the Deployment. A check that inspects those kinds therefore cannot run in the dispatcher's pod and uses your kubeconfig from your workstation instead. Set `ANTHROPIC_ENVIRONMENT_KEY`, `ANTHROPIC_ENVIRONMENT_ID` and `ANTHROPIC_BASE_URL` for it, choosing a base URL that the workstation can reach. The check is `cma-dispatcher preflight`, run after installing the `cma-sandboxes` chart.